Sessions that use async tools on self-hosted Claude Managed Agents 0.20.0 can have their turns fail on an older release. Ahead of a redeploy, and with 0.20.0 still running, allow each such session to finish and archive it afterward. Scheduled deployments call for no edit at all. They can stay as configured through the rollback, with one consequence: they don't run until the deployment is upgraded again.